**My manager wants the recommendations up front, plus an agenda and something to break up the sections. Do I have to shuffle all these slides by hand?**

You can hand that to Claude for PowerPoint, which reorders and re-sequences slides on request. For the new opening, ask "Reorder slides to lead with recommendations first." To separate the parts of the deck, use "Add transition slides between each major section." For the agenda, try "Create an agenda slide that reflects the current structure," which is worth asking after the reordering so that it reflects the new sequence. Read through the result yourself, because the add-in is not recommended as a replacement for your judgment on design and narrative flow.